# Troubleshooting Claude Science

These entries cover common problems with Claude Science, the plugins and interactive viewers in Claude for analyzing data and searching the literature.

**Analyses and skills don't run in a chat.**
Check the **Create and edit files** setting, which appears as **Code execution and file creation** in some accounts. It permits Claude to run code, and both analyses and skills in Claude Science chats depend on it.

**A website or database is unreachable just after setup.**
Give it a few minutes, then try again in a new chat.

**The plugins seem limited, or Claude can't look things up on their websites.**
Two settings are involved in reaching the websites that the plugins list. **Allow plugin-listed web requests** lets Claude look things up on them, and the plugins are limited without it. **Use the internet while making files** is needed as well, so check both.

**Claude can't install a package.**
Installing packages is allowed by **Use the internet while making files**.

**Data that was loaded earlier is no longer in memory.**
An idle chat may have its in-memory data cleared. Continue the chat, and Claude can load the data again.

**Results can't be explored in an interactive viewer on a phone.**
Chats with Claude Science work on a phone or tablet after the plugins have been added on a computer. Exploring results in the interactive viewers takes a computer, so open the same chat there.